In announcing Claude via AWS AI Factories, which runs Claude in a customer's own data center on AWS-operated infrastructure, Anthropic gave three examples of organizations that could benefit from running Claude on critical workloads. They are chip makers protecting sensitive IP (intellectual property), trading firms running a proprietary strategy, and national agencies that need sovereign infrastructure for cyber defense.